# Getting the extra header sent during Claude apps gateway sign-in

If a proxy must see a token header on Claude Code's sign-in to a Claude apps gateway, the path to the header script has to sit alongside the gateway URL. That means editing each place the URL is configured, whether a managed settings file, a macOS profile, or a registry policy. In `managed-settings.json`:

```json
{
  "forceLoginMethod": "gateway",
  "forceLoginGatewayUrl": "https://claude-gateway.internal.example.com",
  "parentSettingsBehavior": "merge",
  "customHeadersHelper": "/usr/local/bin/gateway-headers.sh"
}
```

The last key, `customHeadersHelper`, is the one that adds the header, and it needs Claude Code v2.1.341 or newer.